**If I switch a Managed Agents environment to `unrestricted` networking, that just frees up search and fetch, right?**

It opens more than that. In Claude Managed Agents, `unrestricted` networking gives the whole sandbox full egress (outbound network access), not only the `web_search` and `web_fetch` tools.

The mode is the alternative to `limited` networking, where those tools reach only the hosts in `allowed_hosts`. It fits the case where the sites that a job reads can't be listed in advance. When you can name them, stay on `limited` and list them.

If you do take `unrestricted`, keep secrets and sensitive files out of that sandbox. When you're setting this up for someone else, offer the mode with the full-egress warning and don't choose it for them.